**A silent classifier model change after a Claude Desktop update**

A Claude Desktop on 3P device can move to a different Auto mode classifier model, with no warning, on updating to version 5.11492.5 or later. The trigger is a mismatch between `autoModeClassifierModel` and a model ID stored in the device's Claude Code managed settings. Versions before 5.11492.5 disregard the managed ID, while later ones let it override the key for tasks and local Code sessions. The override comes from Claude Code's environment variable `CLAUDE_CODE_AUTO_MODE_MODEL`, so give it and the key one identical ID.